Afraid of overwriting instructions that already work, a developer at a board game café creates a fresh assistant for every wording experiment. The game-recommendation service now has several near-identical copies with names ending in "final" and "final2".

Claude Managed Agents makes the copies unnecessary. An agent is a persistent, versioned object, and each of its versions is immutable. An update that changes the agent, such as a new system prompt, creates a new version and leaves the earlier one as it was. In the Anthropic Go SDK the call is `client.Beta.Agents.Update`, and the result's `Version` field holds the new number.

A session can still name a specific version when it is created with `client.Beta.Sessions.New`:

```go
Agent: anthropic.BetaSessionNewParamsAgentUnion{
    OfBetaManagedAgentsAgent: &anthropic.BetaManagedAgentsAgentParams{
        ID:      agent.ID,
        Version: anthropic.Int(agent.Version),
    },
},
```

Go SDK 2.16.0 and earlier name that field `OfBetaManagedAgentsAgents`.